Developers staying productive without leaving their existing workflow is one benefit claimed on the Claude Marketplace for a DevSecOps (development, security and operations) platform. The idea is that teams keep working in the tools they already use while Claude-powered agents are connected to the platform. The platform is GitLab, and the claim belongs to its marketplace listing.